Marcus runs analytics for a youth sports league. He has sent his agent a long job and now stares at a silent terminal, unsure whether it is writing, running commands, finished or broken.

Claude Managed Agents reports a session's progress as a stream of events. In the Anthropic Python SDK, Marcus iterates over the beta method `client.beta.sessions.events.stream(session_id)` and branches on `ev.type`:

```python
for ev in client.beta.sessions.events.stream(session_id):
    if ev.type == "agent.message":
        for b in ev.content:
            if b.type == "text":
                print(b.text)
    elif ev.type == "agent.tool_use":
        print("Running commands...")
    elif ev.type == "session.status_idle":
        break
    elif ev.type == "session.status_terminated":
        print("Session terminated")
        break
```

An `agent.message` event carries text blocks in its `content`. The Claude Cookbook's Slack data analyst bot treats `agent.tool_use` as the sign that the agent is running commands, `session.status_idle` as the end of the turn, and `session.status_terminated` as an unexpected stop.